**Logging `input_transformations`: which copy reflects the model that served the request?**

*Our Claude streaming client records `input_transformations` from the first event and ignores the rest. A colleague says that can be wrong when server-side fallback is involved. True?*

Your colleague has a point. With the `thinking-binding-controls-2026-08-01` beta header on a Messages API request, the `Message` object inside `message_start` includes an `input_transformations` array. That is the copy you're recording.

If a server-side fallback occurs mid-stream, the array is sent a second time, in the final `message_delta` event, and that version holds the serving model's entries. So to log what applies to the serving model after a mid-stream fallback, read the array from the final `message_delta` as well as from `message_start`.